Will the assistant forget the seating advice it gave five minutes ago? That worry stalls a developer of a school orchestra scheduling tool. Her code condenses early messages into a summary, and she has learned that the thinking in the remaining turns must go.

The tool uses Claude Opus 5.5, a model with preserved thinking. After a client-side summary or cut, a kept turn's thinking fails the Claude API's prefix check, since the messages it came after no longer exist in the request.

Losing the thinking does not lose the turn. Whether she removes the thinking herself or sends `"drop_block"` (available through `thinking.block_binding` with the `thinking-binding-controls-2026-08-01` beta), Claude Opus 5.5 goes on reading that turn. The seating advice stays in the conversation, and only the thinking that accompanied it is absent.